The chat endpoints of the Compliance API (Get chat messages) retrieve a chat in the unified Claude experience, including the part that ran in the cloud. The remote session list, available to Claude Enterprise organizations, also returns the sessions that such a chat continues in, labeled `cowork_remote`. An export of chats and remote sessions together contains most of that work twice. Keep both records, because each can hold content that the other lacks.